The Claude Console provides usage tracking for the Claude API, and usage is what determines the bill: charges are based on actual monthly usage. Every payment is in USD. Both credit card and invoicing options exist, with major credit cards accepted for standard accounts and invoicing something enterprise customers can arrange.